A call-center supervisor is tired of hearing her staff open each conversation with questions about why the customer rang. Capitec's calls used to start that way too. Capitec Pulse, described in Anthropic's customer case study on the South African bank, works out why a client is calling before the call connects. Clients call from inside the Capitec app, already logged in, over a voice service built on Amazon Connect. A caller takes seven seconds to move through the menu, and in that time agents built mainly on Claude Haiku and Claude Sonnet, running on Amazon Bedrock, assemble a picture of what has probably gone wrong. The person who answers opens with it. Group CIO Andrew Baker's example was, "We would say, hey Eduardo, I see you are trying to increase your limits. Would you like me to help you?"